A ski resort's booking company brings in contract developers every autumn and lets them go every spring. The engineering lead tracks who has access to Claude in a spreadsheet, then spends an afternoon each season matching the Claude Console to it by hand.

This chore can move into code with the Admin API on Claude Platform. It manages an organization's members, workspaces, invites, and API keys programmatically, replacing manual work in the Claude Console. The seasonal routine lines up with its common uses: automating onboarding and offboarding, managing workspace access, and auditing API keys.

The Admin API serves Claude Console and Claude Enterprise organizations. A script authenticates with a Console Admin API key, an access token with the `org:admin` scope, or a personal or service account key scoped to the organization. In a Claude Console organization, sensitive actions such as inviting a member accept only the `org:admin` access token by default.